**I signed in to claude.ai from the import wizard, clicked Fetch export, and right away got "Couldn't fetch your export" with a line about a one-time download. What does a download have to do with it?**

The line reads "The import can't start until a one-time download finishes". Claude Desktop on third-party (3P) shows it when two things are true at once: your computer has no version of the Claude CLI binary that can import a claude.ai export, and the download of one hasn't completed. The Claude CLI binary is the helper program that runs imports and conversations. When you sign in to get your export, the wizard can raise this message immediately after you click **Fetch export**, placed under the heading **Couldn't fetch your export**.